**An alert that never closes itself**

A help desk lead at a manufacturing company opens a ticket whenever a coding session reports that company limits aren't applied. He has been waiting for an "all clear" signal to close tickets automatically.

Claude Desktop 3.6556.1 or later asks Claude Code on the host which permission rules apply. With `otlpEndpoint` set and `otlpDesktopLogLevel` not `off`, a failed check sends `desktop_ssh_policy_check_failed` with these attributes:

- `reason`: `rules` when Claude Code lists none of the sent deny and ask rules as managed policy, or `claude_code` when Claude Code itself reports that it left out the policy
- `backend_kind`: `ssh`, or `wsl` for a Code session in WSL

He can route tickets by those two values. No event marks the recovery, so the collector can't supply his closing signal, and he has to confirm each fix another way.